Wei's newsroom app can already send a question to the meeting's AI, and he now wants a transcript-style list showing each question, its reply and a time. He needs to find where the reply turns up.

In the Zoom Meeting SDK for Windows, answers from AI Query, the AI Companion question-and-answer feature, arrive in the callback `onReceiveQueryAnswer(IMeetingAICompanionQueryItem*)`. The item exposes `GetQueryID()`, `GetQustionContent()`, `GetAnswerContent()` and `GetTimeStamp()`, the last of which returns a `time_t`. The question getter is spelled `GetQustionContent()`, without the first "e" of "question", in the AI Companion example of the partner-built Zoom plugin.

```cpp
void onReceiveQueryAnswer(IMeetingAICompanionQueryItem* pQueryItem) override {
    if (pQueryItem) {
        const zchar_t* queryId = pQueryItem->GetQueryID();
        const zchar_t* question = pQueryItem->GetQustionContent();
        const zchar_t* answer = pQueryItem->GetAnswerContent();
        time_t timestamp = pQueryItem->GetTimeStamp();
    }
}
```

Those values give Wei each row of his list.